A travel company's trip assistant prompts Claude to repeat the supporting passage word for word after every answer about fare terms. The quotes are long, and the developer is paying for them as generated output.

The Claude API citations feature returns those quotes differently. With `"citations": {"enabled": true}` on each `document` block, every citation includes a `cited_text` field holding the exact text being cited, and that field is not counted toward output tokens.

This holds for both formats the assistant uses. Fare terms sent as plain text yield `char_location` citations, brochures sent as PDFs yield `page_location` citations, and both carry `cited_text`. The app can display the field under each answer and drop the quoting instruction. Enabling citations does slightly increase input tokens, because of system prompt additions and document chunking.